To follow one thread of a Claude Managed Agents session, for example a subagent's thread, a client needs that thread's own stream. Copying the shape of the session-level URL leads to a mistake, because `/events/stream` works at the session level only and no `/threads/{tid}/events/stream` route exists. The correct URL puts `stream` directly after the thread ID, and the request must carry the managed-agents beta header:

```
GET /v1/sessions/{sid}/threads/{tid}/stream
```